**Who connects 4,000 CPG manufacturers with retailers**

Across more than 90% of US zip codes, 60,000 frontline teammates demo products and restock shelves overnight for a single company. That company sits between 4,000 makers of consumer packaged goods (CPG) and the retailers that sell those goods, providing retail solutions to both throughout North America. It is Advantage Solutions, a Claude customer whose teammates, Anthropic's case study notes, probably handed over any free sample a shopper has taken at a grocery store.